A solo developer building a booking app for climbing gyms spends her whole day in the terminal. She needs a new checkout screen designed and would prefer to begin from her coding session.

Claude Design can be reached from Claude Code. She can ask for a design from her Claude Code session, either on desktop or in the terminal. She can also use this command, which creates, edits, and syncs design projects:

```
/design
```

Anthropic lists three things she can do when starting in Claude Code. She can import a design into her codebase, she can turn her code into a live prototype, or she can let Claude carry a project all the way through. For the checkout screen, she could ask for the design in her session and then import it into the booking app's codebase.